Once a Claude Managed Agents session on Amazon Bedrock (beta) is terminated or archived, it takes no more events, so a pending request from an MCP server for a person's action can no longer be answered. While the session still accepts events, no clock runs out and the service never picks an answer by default. These rules govern the wait that follows an `agent.mcp_elicitation` event.